# Test plan: what to assert about a strict weather tool call

**Component under test.** A service sends the `get_weather` tool to `claude-opus-5-6` through the Claude API's Python SDK. The tool is marked `"strict": True`, which turns on strict tool use: Claude's tool inputs are made to follow the tool's JSON Schema. The schema is:

```python
"input_schema": {
    "type": "object",
    "properties": {
        "location": {
            "type": "string",
            "description": "The city and state, e.g. San Francisco, CA",
        },
        "unit": {
            "type": "string",
            "enum": ["celsius", "fahrenheit"],
            "description": "The unit of temperature, either 'celsius' or 'fahrenheit'",
        },
    },
    "required": ["location"],
    "additionalProperties": False,
}
```

**Precondition for every case.** The response's stop reason must be `tool_use`. Both guarantees of strict tool use, a schema-conforming `input` and a valid tool `name`, are stated for that stop reason, so a response that stopped differently is out of scope for the assertions below.

**Cases.**

1. *Block shape.* The call arrives as a content block whose `type` is `tool_use`, holding a `name` and an `input`. The arguments are read from `response.content[x].input`.
2. *Name.* The `name` belongs to a tool provided in the request or to a server tool.
3. *Required field.* `location` is present and is a string.
4. *Enum.* When `unit` appears, it equals `celsius` or `fahrenheit`. Its absence is a pass, because only `location` is required.
5. *Extra keys.* Nothing besides `location` and `unit` appears, since `additionalProperties` is `False`.

**Sample fixture.** A question about San Francisco's weather gives this block:

```json
{
  "type": "tool_use",
  "name": "get_weather",
  "input": {
    "location": "San Francisco, CA"
  }
}
```

It passes all five cases with `unit` left out.